App Attest setup for Claude for Foundation Models, the beta Swift package that connects Claude to Apple's Foundation Models framework, has three prerequisites. You need your Apple Developer Team ID, and you need the admin role in your Claude Console organization, where the app gets registered. On the Xcode side, the app target must have the **App Attest** capability, which you add under **Signing & Capabilities**. The package itself requires Xcode 27, also in beta.